Two pods stand ready for new sessions by default when Claude Managed Agents (beta) sandboxes run through Anthropic's `cma-sandboxes` Helm chart on Amazon EKS or any other cluster apart from Google Kubernetes Engine. On GKE, this standby behavior does not apply. The waiting pods are called the warm pool, and their number comes from the chart setting `sandbox.warmPoolSize`.